# How the direction of a model switch affects preserved thinking

On the Claude API, a `thinking` block holds a model's reasoning, and its `signature` records which model produced it. When a client sends the block back later, the API runs a model check, asking whether the model now serving the request reads blocks from the producing model. A separate prefix check then asks whether the conversation before the block is unchanged. The outcome of the model check depends on the direction of the switch.

**Upgrade.** Claude Fable 5.1 reads thinking from Claude Opus 5 and Claude Fable 5, among other earlier models. Moving a conversation up to it requires no work. The blocks are kept, passed to the model and counted as input tokens, and the response shows `input_transformations` as `[]`.

**Downgrade.** Claude Opus 5 and Claude Fable 5 cannot read Claude Fable 5.1's blocks. The API omits those blocks from that one call and does not bill their tokens. The request succeeds without that reasoning, and the client's `messages` array is untouched. With the preserved-thinking beta header on, every omitted block is reported:

```
{"type": "thinking_dropped", "reason": "model_binding_mismatch", "path": ...}
```

As of 2026-09-03 the status is 200 whether `prefix_mismatch_behavior`, the setting for prefix-check failures, is `"error"` or `"drop_block"`. No diagnosis header appears, since that header belongs to the prefix check.

**Round trip.** A conversation can go from Claude Fable 5.1 to an older model and back with no loss, as long as the client keeps the history intact. After the return, Claude Fable 5.1 reads its blocks from before the switch, the older model's block, and its new blocks. A turn from another model does not break the chain of Claude Fable 5.1 blocks. Sending that same history to the older model drops exactly the Claude Fable 5.1 blocks and keeps the older model's own.